**Managed-config URL settings and embedded credentials in Claude Desktop**

Managed-config URL settings, the managed configuration values that hold a URL, had a breaking change in Claude Desktop v1.32352.0 on 2026-08-17. They began rejecting values that embed credentials in the form `https://user:password@host…`. A configuration that relied on that form fails to load until the credentials are removed. Authentication should be sent with `bootstrapHeaders` or `bootstrapHeadersHelper` instead, and those two keys are available from v1.32885.1.